**Loading a subdirectory's skills, commands, and agents in Claude Code**

Suppose a folder such as `packages/app` sits inside the directory where you are running Claude Code, and you want its skills, commands, and agents to load. You already have file access to that folder, so access isn't the missing piece. The command that loads this content is `/add-dir`, followed by the subdirectory path. One check comes first: the folder's real location, after symlinks are resolved, must be inside the working directory.